**Decision guide: spending more or less reasoning with Claude Opus 4.7**

Claude Code users have two controls over how much Claude Opus 4.7 reasons: the effort level and the wording of the prompt. This guide applies Anthropic's April 16, 2026 advice to common situations.

**You have just upgraded.** Try different effort levels instead of porting your previous setting. The choice need not hold for a whole task, because levels can be switched midway to manage reasoning and token usage.

**Cost or latency is the priority, or the work is tightly scoped.** Use medium or low. Opus 4.7 will be less capable on harder tasks than at higher levels, but Anthropic says it still outperforms Opus 4.6 running at the same effort, sometimes with fewer tokens.

**You run concurrent sessions, or want lower spending without a large quality drop.** Choose high, which balances intelligence and cost.

**You are testing the model's maximum ceiling in evals, or the use is extremely intelligence-sensitive and cost is no concern.** These are the cases for max. It extracts additional performance on genuinely hard problems, yet its returns diminish and it is more prone to overthinking, so Anthropic advises choosing it deliberately.

**You want more thinking.** Ask for it directly with something like:

```
Think carefully and step-by-step before responding; this problem is harder than it looks.
```

**You want less thinking.** Try something like:

```
Prioritize responding quickly rather than thinking deeply. When in doubt, respond directly.
```

The second prompt saves tokens, and Anthropic cautions that Opus 4.7 may then lose some accuracy on harder steps.